**I subscribed to Claude Pro on my iPhone, and now I want to change how I pay and grab a receipt. Is that done in Claude's settings?**

It's done in your Apple account. When you subscribe to Claude Pro, Max, or Ultra through Claude for iOS, the Apple App Store handles the payment, so your payment method and receipts are managed in your app store account. The same applies to Claude for Android, where Google Play handles payment. Claude's own Settings > Billing page is where you manage the payment method and invoices for Pro, Max, and Ultra subscriptions that were purchased on the web. Where you bought the plan decides where you look.